# Comparison: Claude for Customers and Claude for Staff at J.Crew, JPMorganChase, IDC and T-Mobile

Four articles on Anthropic's Claude enterprise announcements page in late 2026 can be compared by who benefits from Claude: the company's customers, its own people, or both.

| Company | Article date | Outward-facing use | Internal use |
|---|---|---|---|
| IDC | Oct 28, 2026 | Claude integrated into the Quanta platform | Claude rolled out across IDC's business |
| JPMorganChase | Nov 9, 2026 | (not the article's headline topic) | Claude Code expanded to more employees |
| J.Crew | Nov 12, 2026 | Style Advisor for online shoppers | (not the article's headline topic) |
| T-Mobile | Dec 17, 2026 | Better customer experiences | Improving how it builds technology |

J.Crew's story leads with the shopper. Its Style Advisor, which the article called new, uses Claude to make online shopping more personalized, and it offers complete looks instead of individual products.

JPMorganChase's story leads with staff. The article reported that the firm extended Claude Code to more employees across the firm.

IDC did two things, as the title "IDC brings Quanta into Claude and adopts Claude across the company" indicates. The company integrated Claude as part of its Quanta platform, and it also rolled Claude out across its own business.

T-Mobile likewise spans both columns. According to its article, T-Mobile was using Claude to improve how it builds technology and delivers better customer experiences, with examples that ranged from launching new wireless experiences to tackling complex engineering challenges in minutes.